**`org:` patterns in Claude Approvals**

The `org:` prefix, followed by a repository name or wildcard, starts a `paths` pattern in an organization policy, the Claude Approvals policy file kept in the `claude-config` repository.

| Pattern | Matches |
| :- | :- |
| `"org:**"` | Every file of every repository |
| `"org:web-*/src/**"` | The top-level `src` folder of repositories whose names start with `web-` |
| `"org:**/.claude/**"` | A `.claude` folder at any depth, in every repository |
| `"!org:sandbox/**"` | Excludes the `sandbox` repository from the rule |
| `"src/**"` | The `src` folder of the config repository alone |